**Permission rule form in Claude Code: `Tool` or `Tool(content)`**

A permission rule in Claude Code settings names a tool and what it may do, in the form `Tool` or `Tool(content)`. A rule with content must end at the closing ")", and parentheses inside the content are literal. These rules are well formed:

```json
{
  "permissions": {
    "allow": ["Bash(npm run lint)"],
    "deny": ["Read(./.env)"]
  }
}
```

`Bash(ls) x` is malformed because text follows the closing parenthesis, so Claude Code skips it.